A contractor finishes testing, and you clear their address to free one of the 10 slots. Has their access ended at that moment? Not necessarily. Tokens that your app obtained for them beforehand might remain usable right up to their expiry. Keep this in mind whenever you take someone off **Test users** in the Claude Console for an OAuth app that uses Sign in with Claude, a beta service.